**Q: Should I proactively add every Claude Opus 5.6 prompting pattern to my system prompt, just to be safe?**

No. If your prompts already run on Claude Opus 5.5, keep them, and edit only where you actually observe a behavior that the Prompting Claude Opus 5.6 guide describes. An agent that reads more than a task needs calls for the research pattern, while an agent that doesn't show the problem needs no change. Some patterns carry a cost: in Anthropic's testing, the progress-update text used about 10 percent more output tokens.

The order differs for prompts written for a model earlier than Claude Opus 5.5. In that case, read the Prompting Claude Opus 5.5 guide first.